Students at a network-security bootcamp practice with a lab assistant built on the Claude API. Finance wants to know why the invoice exceeds the developer's estimate, which he derived from token totals that he has triple-checked.

Two costs are not visible in token counts alone. The first is price modifiers: a request that sets `speed`, `inference_geo` or another such parameter is billed at a premium over the standard rate. He searches the request code for them and takes the rates from Anthropic's Pricing page.

The second is refusals. Some responses that end with `stop_reason: "refusal"` are billed, though not all of them. He counts how many lab responses end that way, and if the share is meaningful, he sizes refusals as their own line item in the cost profile.